**Skipping the approval question for one tool**

Viktor, a game designer, is testing a dice roller he built for Claude. In his terminal chat, Claude Code asks for permission before calling it, and he wants a test run that doesn't stop for him.

The roller is the `roll_dice` tool on an MCP server, a program that gives Claude callable tools, registered in Claude Code as `quickstart`. In an interactive `claude` session without `--allowedTools`, Claude Code asks for permission before it calls the tool. The `--allowedTools` flag lets Claude call a named tool without stopping to ask. Viktor passes the tool's full name, which follows the pattern `mcp__<server>__<tool>`:

```bash
claude -p "Roll three 20-sided dice using the quickstart server and tell me each roll and the total." \
  --allowedTools "mcp__quickstart__roll_dice"
```

Here `claude -p` runs that single prompt without an interactive session and prints the answer.